While you are looking for papers with Claude Science, the research plugins in Claude, you might see Claude suggest an outside service suited to your area of study. What Claude is offering is a connector, the mechanism through which Claude uses such services, and in this case it is one that searches papers in your field.